**Workspaces, members, external keys, telemetry destinations: which credential for Terraform?**

On the Claude API, the Anthropic Terraform provider manages workspaces, workspace members, external keys, OpenTelemetry destinations and organization user data sources with any of three credentials: a federation profile whose rule has `org:admin`, a login with `--scope org:admin`, or an Admin API key. A workspace-scoped Developer API key doesn't work for them.

The Admin API key comes with a catch. To change workspace members (`anthropic_workspace_member`), external keys (`anthropic_external_key`) or OpenTelemetry destinations (`anthropic_telemetry_destination`), use an `org:admin` token instead. That means the federation rule or the login. An Admin API key is an organization-level credential, so a provider block that uses one can't set `workspace_id`.